Five percent is the dividing line for deciding what happens to a price target after an earnings report. Estimate revisions above it usually lead to a new target, while revisions below it may leave the existing target in place. The threshold is not the only trigger, since a stronger or weaker investment thesis may move the target with no estimate revision at all. This guideline is the price target decision in the earnings-analysis skill of Anthropic's earnings-reviewer plugin, whose output is draft work staged for human sign-off.